**What to have ready before connecting an S3 bucket in the Claude Console**

Have your AWS account ID, an AWS region, and a bucket name at hand before you connect customer-owned storage for Enterprise Frontier Safeguards (EFS, in beta). Never reuse the name of a bucket you already own. You enter these after choosing **Amazon S3** and clicking **Continue**, with the name going under **New bucket name**. Next, **Create in AWS** offers **CloudFormation**, **Terraform**, or **Your own tooling**, and you skip it if its file has already been run. **Test setup** comes last and reports what needs fixing. All of these steps belong to the **Connect storage** dialog.